**Q: Two worktree questions. Can a background session in Claude Code edit my working copy directly? And can I pick where worktrees land on my remote box?**

Yes to both, with different keys and different scopes. `worktree.bgIsolation` can let background sessions edit the working copy without a git worktree. You can set it in any Claude Code settings file: user, project, local or managed.

For the remote machine, use `worktree.location`, which chooses where Desktop SSH sessions create their worktrees there. This key is narrower: it works only in the user file, `~/.claude/settings.json`. The project file `.claude/settings.json`, the local file `.claude/settings.local.json` and organization-managed settings are all outside the scope of `worktree.location`.